**We aren't a Claude Enterprise customer, but I'd like to try the Compliance API's session transcript endpoints. Can we, and what would come back?**

You can't: the session transcript endpoints are available only to Claude Enterprise organizations. They expose sessions from Claude apps and agents, such as Cowork and Claude Code, to compliance reviewers, and they support two kinds of work: eDiscovery (electronic discovery) exports and data loss prevention (DLP) enforcement.

For an organization that qualifies, each session is a single conversation with Claude. Its transcript is the sequence of user prompts, assistant responses, and tool calls and results in that conversation, so a reviewer sees tool activity as well as the messages. Coverage of some products is in beta.